While building a price-comparison service, a developer asks Claude to search a shop's website. The response holds three instructions at once: click the search box, enter a query, press Enter. She wonders whether something has gone wrong.

This is the normal response shape for the browser use tool (`browser_toolset_20260801`) on the Claude API. A single assistant turn carries one or more `tool_use` blocks, and the response's `stop_reason` is `tool_use`. Each block names a member tool, which is one browser operation in the toolset. Several blocks in the same turn are called a batch action, and her response is a typical one: `left_click`, then `type`, then `key`.

Her application should treat `stop_reason: "tool_use"` as the signal that browser work is waiting, run the calls in the order they appear, and return a `tool_result` for each block.